**Server-side fallback: status, platforms and models**

`server-side-fallback-2026-07-01` is the beta header for server-side fallback, which retries a refused request on another model and returns one response. The feature has beta status on both of its platforms, the Claude API and Claude Models on Google Cloud (Anthropic managed). Supported models by family:

- Opus: `claude-opus-5`, `claude-opus-5-5`, `claude-opus-5-6`
- Sonnet: `claude-sonnet-5-5`, `claude-sonnet-5-6`
- Fable: `claude-fable-5`, `claude-fable-5-1`, `claude-fable-5-2`
- Mythos: `claude-mythos-5-1`, `claude-mythos-5-2`